More than 2,700 health facilities spread across 40 countries, reaching 16.8 million people each year with health care and humanitarian aid: those figures describe the International Rescue Committee, known as the IRC. They appear in a customer Q&A published by Anthropic, which lists the organization's industry as nonprofit, its size as large and its product as Claude Enterprise.